Marek's team reaches Claude through Bedrock under its own setup, and a colleague working on an official Claude Code plugin asks why none of its usage events show up from their machines.

Claude Code's `telemetry` mod sends nothing wherever the CLI's own analytics are off. Those places are:

- under `DISABLE_TELEMETRY`, `CLAUDE_CODE_DISABLE_NONESSENTIAL_TRAFFIC` or `DO_NOT_TRACK`;
- in a test run;
- on any third-party provider (Bedrock, Vertex, Foundry and kin) that the host does not manage;
- on a cloud gateway, indicated by the environment's switch or the managed policy's login pins;
- on a deployment with its own OAuth URL.

Marek's case is the third: Bedrock is a third-party provider, and the host does not manage it there. The condition matters, since that rule covers only providers the host does not manage.